Entries in `usageTags`, the beta key (since 18.57950.0) that defines user-applied tags in Claude Desktop on 3P (third-party deployments), have three settings that shape user input. `values` is a list users pick one item from; if unset, they type any text. `required` makes users fill in the tag to create a project. `chatsAndSessions` controls whether users can tag a chat or session outside a project, and is `off` (default), `optional` or `required`.

```json
{"name": "client", "values": ["alpha", "beta"], "required": true, "chatsAndSessions": "optional"}
```